**How to add an action template to the email-agent demo**

These steps apply to the TypeScript `ActionsManager` class from the Actions Specification (v2) of the email-agent demo in anthropics/claude-agent-sdk-demos. A template is the reusable definition behind a one-click action in the chat.

1. Create a `.ts` file in `agent/custom_scripts/actions`. `loadAllTemplates()` loads only names that end in `.ts` and don't start with `_`. While a template is unfinished, an underscore prefix such as `_example-action.ts` keeps it out of the loaded set.

2. Export a `config` that has an `id`, and export a `handler` function.

```typescript
import type { ActionTemplate, ActionContext, ActionResult } from "../types";

export const config: ActionTemplate = {
  id: "example_action",
  name: "Example Action Template",
  description: "What this template does",
  icon: "🚀",
  parameterSchema: {
    type: "object",
    properties: { recipient: { type: "string", description: "Email recipient" } },
    required: ["recipient"]
  }
};

export async function handler(
  params: Record<string, any>,
  context: ActionContext
): Promise<ActionResult> {
  context.log(`Recipient: ${params.recipient}`);
  return { success: true, message: "Done" };
}
```

3. Save the file. If `watchTemplates(onChange)` is running, it is watching the directory with `watch` from `fs/promises`. Any event on a `.ts` file makes it call `loadAllTemplates()`, which clears the template map and rebuilds it, and the new array of configs goes to your `onChange` callback. Each file is loaded with ``await import(`${filePath}?t=${Date.now()}`)``, a dynamic import with the current timestamp appended as a query string.

4. Check the console. `Loaded action template: example_action` means that the template was registered under its `config.id`, not its file name. The warning `Invalid action template <filename>: missing config or handler` means that the file was skipped. An import error is logged for that file alone, and the remaining templates still load.